A product designer edits her team's website now and then, and she has watched engineers get help from Claude Code in a black window full of typed commands. She would like the same help, but she has never been comfortable there and prefers windows and buttons.

The Desktop app suits her. It gives Claude Code a graphical interface, so she can use it without the terminal at all. Downloads exist for macOS, Windows and Linux, which covers her MacBook as well as a teammate's Windows laptop and another's Linux machine. She downloads the macOS version instead of pasting an install command into a terminal. If she later wants the command-line version, Claude Code's terminal guide shows first-time users how to open a terminal and paste the install command.